**Get a Dream on Claude Platform on AWS**

Get a Dream, the research-preview call that retrieves a dream (an asynchronous job that reorganizes a memory store), uses the regional host `aws-external-anthropic.$AWS_REGION.api.aws` on Claude Platform on AWS. The curl request is signed with `--aws-sigv4` and `--user`, and it adds a session token header and a workspace header.

```bash
curl https://aws-external-anthropic.$AWS_REGION.api.aws/v1/dreams/$DREAM_ID \
    -H 'anthropic-version: 2026-10-21' \
    -H 'anthropic-beta: dreaming-2026-04-21' \
    --aws-sigv4 "aws:amz:$AWS_REGION:aws-external-anthropic" \
    --user "$AWS_ACCESS_KEY_ID:$AWS_SECRET_ACCESS_KEY" \
    -H "x-amz-security-token: $AWS_SESSION_TOKEN" \
    -H "anthropic-workspace-id: $ANTHROPIC_AWS_WORKSPACE_ID"
```